An engineering manager has two complaints. Experiments made around the company have no shared place to be seen, and his developers hear about customer frustrations late. Omni handles both, according to "The Claude Code guide for startups" (August 20, 2026).

For the first, Omni has a dedicated Slack channel for Claude-generated prototypes, with contributions from everyone, including senior technical staff. For the second, it practices the corollary of "everyone ships," which is "everyone talks with customers." Chris Merrick, Omni's co-founder and CTO, said that engineers don't naturally gravitate toward customer calls, yet Omni deliberately puts them in front of customers because it closes the feedback loop faster. To copy the pattern, the manager would open one channel for prototypes, have senior staff post there too, and schedule his engineers onto customer calls on purpose.